**Worked example: a new campaign and a bid change with OG for Google Ads**

Suppose that an advertiser has added "OG for Google Ads: Manage, Audit & Report" from the Claude marketplace. The plugin is listed as a way to manage a live Google Ads account in plain words, so the advertiser phrases each request as an ordinary sentence.

**Request one: create a Shopping campaign.** Shopping is among the campaign types covered by `google-ads`, the item included in the plugin and described as "Google Ads with Opus Growth". The other types in that description are Search, Performance Max, Demand Gen, Display and App. According to the plugin's marketplace listing, new campaigns start paused, so the advertiser should expect the Shopping campaign to be in a paused state once it is created.

**Request two: change bids in the account.** Bidding is one of the areas named for `google-ads`. A bid adjustment is an account change, and the listing says that account changes show a preview first. The advertiser should therefore expect to see a preview of the new bids ahead of the change itself.

**Other areas the advertiser could ask about.** Besides campaign types and bidding, the `google-ads` description names keywords, negatives (negative keywords), search terms, ads and extensions, audiences and conversion tracking.

The two behaviors in this example have different scopes as the listing states them: the paused start applies to new campaigns, while the preview applies to account changes.